Staff at an airline catering company sign in to their agent platform through the same identity server that will now issue tokens to the menu-planning agents. A colleague asks whether a tool server that receives an agent's token could turn around and use it against the platform.

It could, if the audiences overlap. This matters when one authorization server issues both the single sign-on tokens of a self-hosted Claude Managed Agents deployment and the access tokens for workload authorization grants, the signed JWTs that the deployment trades on behalf of agents.

The deployment's `auth.issuers` entry for that server has an `audiences` setting. The authorization server's administrator gets those values and keeps them out of every token issued to agents. Otherwise an MCP server could call the deployment's API. An agent's token carries an audience that only the MCP server in `resource` accepts.